Labeling a vault and labeling a credential inside it look like the same step in Claude Managed Agents, yet Go code cannot reuse one form for both. A credential's label, for example "Alice's Slack", goes through the `anthropic.String` helper. The label of the vault that holds it, for example "Alice", is assigned directly. The field is `DisplayName` in both cases, wrapped in `anthropic.BetaVaultCredentialNewParams` and unwrapped in `anthropic.BetaVaultNewParams`.

```go
vaultParams := anthropic.BetaVaultNewParams{}
vaultParams.DisplayName = "Alice"

credParams := anthropic.BetaVaultCredentialNewParams{}
credParams.DisplayName = anthropic.String("Alice's Slack")
```